**Q: The nonconformance report I inherited never says which requirement the part failed. Does root-cause-capa stop dead, or can I still get something useful?**

You still get the investigation, but not the deliverables. In the root-cause-capa skill of Claude for Manufacturing, a nonconformance report (NCR) with no cited requirement blocks three things: the 8D corrective action report, the customer pack, and the diff used to review the pack's redactions. The skill points you back to the `ncr-writeup` skill, and its reason is that "nonconformance is always against a requirement." The investigation itself proceeds as a draft. It produces ranked candidate causes and an evidence appendix, labelled draft and blocked from the 8D.